Check O4, rationale notes, belongs to the `k12-lesson-differentiation` skill in Anthropic's k12-teacher-skills repository and is confirmed in the teacher plan. It requires two sections, `Why this works (1)` and `Why this works (2)`, each of which names a specific tier design choice and states a reason for it. Generic statements such as "scaffolds help learners" fail. The two sections are required and cannot be dropped to meet page caps; other content is tightened instead.